After deleting his project folder and cloning the repository again under the same name, a student returned to his open terminal. The path in his prompt looked correct, yet Claude Code kept saying that the current directory no longer exists.

His shell was still holding the deleted directory, even though a new one now sat at the identical path. Claude Code's fix for a recreated directory is to make the shell enter the path afresh, either by leaving and re-entering it or with this command, and then to launch again:

```bash
cd "$PWD"
claude
```

When nothing was recreated at that path, the fix is to change to any directory that exists, such as the home directory or a project directory, and run `claude` from there.